Homeowners type questions about wasps and rodents into a pest-control company's chat, and Claude's replies stream onto the screen. The developer listed three backup models, and some refusals do move on to them. Others simply end the stream, with all three backups unused.

The retrying is done by client-side fallback, a beta SDK middleware that resends refused requests to the models a developer lists. In a stream, it has an extra requirement: it needs a credit token to continue. Some refusals have no credit token, and those streams end in the refusal even though fallback models remain.

The affected cases differ by SDK, and Anthropic's client-side fallback reference lists them for each one. The chat therefore has to plan for this outcome, by retrying the request without streaming or by handling the refusal in its own code.